Kenji volunteers for a community choir and is wiring up rehearsal calls on its website. He has the signing code working but is unsure which fields go inside the token, and what happens when the browser does not say what role a singer should have.

The Zoom plugin for Claude, in Anthropic's knowledge-work-plugins repository, shows the Zoom Video SDK JWT payload (the data inside the signed session token) in its Next.js examples:

```typescript
const payload = {
  app_key: process.env.ZOOM_SDK_KEY,
  tpc: topic,
  role_type: role || 1,
  version: 1,
  iat,
  exp,
};
```

There are six fields. `app_key` carries the value of `ZOOM_SDK_KEY`, and `tpc` is the session topic. `role_type` takes the requested role, and `role || 1` makes it default to 1 when none is sent. `version` is set to 1, while `iat` and `exp` hold the issue and expiry times.